**`running` is the only open `status`**

`status` on a Claude API `tool_result` block takes three values, and they divide into one open state and two closed ones. `running` says that the call is still in progress and accepts more results. `completed` says that the call has ended. `failed` also ends the call and marks it as an error. Once a final result has been sent with either closing value, the application sends nothing more for that call and drops any output that arrives afterward.